**I assumed `task_budget.total` has to stay at or below `max_tokens`. Is that rule right, or is it the other way around?**

Neither ordering is required. In the Claude Messages API the two values are independent (orthogonal), because they cover different spans.

`max_tokens` is a hard cap on the tokens generated in one request. `task_budget`, a beta setting in `output_config` that needs the `task-budgets-2026-03-13` header, is an advisory cap across the full agentic loop, which can involve many requests.

A budget of 64,000 tokens can sit beside `max_tokens=128000`, and a budget larger than `max_tokens` is equally valid, since the loop may spread its spending over several requests. Choose the first by how much total work the task needs and the second by how much one request may generate.